**For a throwaway test I tacked `?client_id=...&client_secret=...` onto the Claude Platform OAuth token URL and it was rejected. What did I do wrong?**

The placement is the problem: `auth.claude.com` rejects credentials in a URL query string. Claude Platform OAuth (beta) expects them in the request body, in one of two formats, JSON or form-encoded (`application/x-www-form-urlencoded`), with a `Content-Type` header that matches the format you chose.

```
POST https://auth.claude.com/v1/oauth/token
Content-Type: application/x-www-form-urlencoded

grant_type=refresh_token&refresh_token=...&client_id=...&client_secret=...
```

Moving the credentials into an HTTP Basic `Authorization` header won't fix it either. `auth.claude.com` doesn't read credentials from that header, and the pushed authorization request (PAR) endpoint can refuse a request that carries one, so leave it off.